A front-end developer is building an admin screen that shows a group's name and dates. The live connection is not wired up yet, so she needs realistic sample values for a mock.

The example response of the Claude API's Get RBAC Group endpoint, which retrieves an RBAC Group by ID, supplies them. It shows a group whose `name` is `"Engineering"` and whose `source_type` is `"direct"`, with two timestamps in the same format:

```json
{
  "created_at": "2024-10-30T23:58:27.427722Z",
  "name": "Engineering",
  "source_type": "direct",
  "updated_at": "2024-10-30T23:58:27.427722Z"
}
```

These four fields are an excerpt of the full example. Her date formatter should cope with strings written this way, with a `T` between date and time, six fractional digits and a trailing `Z`. The real data comes from the RBAC Groups API, which only Claude Enterprise organizations can use.